**My DeepSearchQA score came out well below what I expected, yet the logs show zero exceptions. Where should I look?**

Check for silent server-tool throttling, which is one possible cause. The Messages API enforces server-tool rate limits separately from model token limits, and hitting them doesn't raise an API error, so a run can look clean while its tool calls are being refused. Go through the run transcript and look for code-execution cells that print `rate_limit_error` or `too_many_requests`. In the Claude Cookbook's Python agentic search harness, the `sample()` function runs one question and returns the transcript as a list of per-turn strings:

```python
result = sample(question)
for line in result["transcript"]:
    print(line + "\n")
```

If those strings appear, lower your concurrency or contact Anthropic support for higher tool rate limits.